**Giving a debate simulator a distinctive look**

Someone who wants a practice tool with its own visual character can describe that look to Claude, for instance an offwhite design with a grayscale foundation, blueprint grids and paper textures. Naming admired brands or design works also serves, as does pasting code snippets taken from appealing designs. These are the ways to customize the design of an artifact, the interactive tool that Claude creates.